Half a sentence left on screen, apparently still being typed, is what a Claude Managed Agents (beta) client risks if it ends previews only on the buffered `agent.message`. That event is not certain to arrive after an interruption or an error in the turn. A second signal does arrive in those cases and means that the deltas for that model request are over, so open previews can be shut. The signal is `span.model_request_end`.